# Code review: estimating the cost of a web search call (Python SDK)

The change under review calls the Claude API with the web search tool, a server tool that Anthropic runs on its own infrastructure:

```python
client = anthropic.Anthropic()
response = client.messages.create(
    model="claude-opus-5-6",
    max_tokens=4096,
    tools=[{"type": "web_search_20260209", "name": "web_search"}],
    messages=[{"role": "user", "content": "What is the latest on the Mars rover?"}],
)
print(response.content)
```

The author's cost note counts only the tokens in the question and the answer. Three corrections are needed.

**Add the per-search charge.** Tool use pricing has three parts: all input tokens sent to the model (the `tools` parameter included), the output tokens generated, and usage-based charges for server-side tools. Web search bills for each search performed, on top of tokens. The same caution would apply if the code execution tool were added later, since it has usage-based charges too.

**Add the tool use system prompt.** Because the request passes `tools`, the API automatically inserts a system prompt that enables tool use, and its tokens are added to the normal input and output tokens in the total cost. No `tool_choice` is set here, so the default of `{"type": "auto"}` applies. For Claude Opus 5.6 under `auto` or `none`, the prompt is 285 tokens. Claude Sonnet 5.6 has the same 285, while Claude Opus 5.5 and Claude Sonnet 5.5 each use 286.

**Do not borrow the estimate from a client tool.** A client-side tool, one that the application runs itself, is priced like any other Claude API request. That simpler model does not carry over to a server-side tool, which can incur further charges according to its usage.